A procurement lead preparing a renewal review wants to know which Claude tools each employee actually works in, and one total per person would hide that. A row from the Claude API's List User Activity endpoint, `GET /v1/organizations/analytics/users`, already splits activity by product. Calling it takes a Claude Enterprise plan and an API key with the `read:analytics` scope.

The objects on a row are `chat_metrics`, `claude_code_metrics`, `cowork_metrics`, `design_metrics`, `office_metrics`, `science_metrics` and `chat_cowork_unified_metrics`. The last one has two parts, `chat` and `sessions`, for activity recorded while members had Chat and Cowork unified turned on. `claude_tag_metrics`, covering Claude Tag in Slack, is optional. To identify the person, a per-member row carries a `user` object:

```json
"user": {
  "id": "id",
  "email_address": "email_address",
  "type": "user"
}
```